Building apps from Claude in a shared team workspace is one use named in a Claude marketplace listing, and sixteen app-related tools appear on that page. Three have publish in the name: `type_apps_publish`, `type_apps_publish_first` and `type_apps_get_publish_approval`. Two mention access: `type_apps_get_access` and `type_apps_set_access`. Two begin with resolve: `type_apps_resolve` and `type_apps_resolve_session`. The other nine are `type_apps_checkout`, `type_apps_deploy_development`, `type_apps_get_build`, `type_apps_list`, `type_apps_logs`, `type_apps_prepare`, `type_apps_save_source`, `type_apps_scaffold` and `type_apps_share`. All sixteen belong to the Type plugin.